**How to Keep a Claude Skill's SKILL.md File Lean**

A Claude skill is defined by a SKILL.md file of custom instructions, which can point to additional files. Anthropic's guide "How to create Skills" (November 19, 2025) advises authors to avoid bloating the context window with unnecessary content. The steps below apply that advice.

1. **Sort the content.** For each piece of information, ask whether it needs to be loaded every time or only conditionally.
2. **Write a menu.** When a skill covers multiple distinct processes or options, the guide recommends a "menu" approach, in which SKILL.md describes what is available.
3. **Link by relative path.** Give each process or option a separate file and reference it from SKILL.md with a relative path. Claude then reads only the file relevant to the user's task and leaves the others untouched for that conversation.
4. **Do not force exclusivity.** The separate files don't need to represent mutually exclusive paths. The key principle, according to the guide, is to break content into reasonable chunks and let Claude select what the task at hand requires.

The docx skill, the guide's first real-world example, references such a file. Its workflow for creating a new Word document from scratch relies on docx-js, which creates Word documents using JavaScript/TypeScript, and links to the details by relative path:

```
Read [`docx-js.md`](docx-js.md) (~500 lines) completely from start to finish.
```

This step is marked mandatory, and the skill tells Claude never to set range limits when reading the file. After reading it, Claude is to write a JavaScript/TypeScript file using the Document, Paragraph and TextRun components and export the result as .docx with `Packer.toBuffer()`.